A mobile fitness app's repository is about to be renamed, and its developer wonders whether a stranger who later takes the old name could deploy into the team's Claude API workspace from GitHub Actions.

The protection sits in the Workload Identity Federation rule, which decides which identity tokens may be exchanged for access. Its `claims` should identify the workload: the repository, its owner, the branch or environment, and the event that started the run. Claims holding IDs are preferable to names, since a name can be reused after a rename or a deletion.

In Anthropic's Terraform provider, the `match` argument of `anthropic_federation_rule` looks like this:

```hcl
match = {
  claims = {
    repository_id       = var.github_repository_id
    repository_owner_id = var.github_repository_owner_id
    ref                 = "refs/heads/main"
    event_name          = "push"
  }
}
```

Both ID variables are strings holding numeric IDs.